After an operator writes a custom address list for the Claude Enterprise MCP tunnel proxy, servers that were reachable before can drop out of the allowed set. The cause is replacement: the custom list discards all three default ranges (`10.0.0.0/8`, `172.16.0.0/12`, `192.168.0.0/16`). If other MCP servers sit in a private range such as `10.0.0.0/8`, that range must appear in the new list too. The `mcp-proxy` setting involved takes IPv4 addresses or ranges and is named `upstream.allowed_ips`.